Platform engineer Wen maintains the gateway through which her company's Claude Code requests pass. She has two questions. Can she turn away requests from a colleague whose copy of Claude Code never picked up the company's settings? And when she debugs a problem, can she see who signed in and where a request came from?

Claude Code 2.1.340 answered both with gateway additions. The first is the option `managed.require_loaded_settings`, which refuses requests from people whose Claude Code hasn't loaded the organization's settings. The second concerns the gateway's audit events: as of 2.1.340 they include sign-ins, along with each request's IP address and user agent.

Wen uses `managed.require_loaded_settings` for the first question. For the second, she reads the audit events, where those details now appear.